Configuration needs checking, and correcting where it differs, before you replace a certificate authority (CA) that setup created for a Claude Enterprise MCP tunnel. On Docker Compose, compare `.env` and the `setup` service with the reference deployment; the allowed differences are your own values, forward proxy lines and a `COMPOSE_PROJECT_NAME` line. On Helm, look in `values.yaml` (on Argo CD, the Application) and confirm that `setup.skip` is not `true`, that `tunnel.domain` has a value, and that the sole entry in `certificates` is `setupTokenSecret`, which names `tunnel-setup`.